A self-hosted environment shows what a Claude Code mod draws when it runs Claude Code v2.1.326 or later. A mod is a plugin made of JavaScript or TypeScript event handlers, and it can draw interface parts such as a pane beside the transcript or a band above the prompt. The version requirement applies to the copy of Claude Code running in the self-hosted environment.